**Q: My understanding is that the private-equity `ic-memo` command in anthropics/financial-services is short and mostly points Claude at a skill. Correct?**

Yes. The command file, `plugins/vertical-plugins/private-equity/commands/ic-memo.md`, has a brief body, and its main instruction to Claude is this:

```
Load the `ic-memo` skill and draft a structured IC memo synthesizing due diligence findings, financial analysis, and deal terms.
```

So the command and the skill share the name `ic-memo`. IC stands for investment committee, and the memo is meant to be structured and to bring three kinds of material together: findings from due diligence, financial analysis, and the terms of the deal. According to the repository's README, such memos are drafts for a qualified professional to review, and the agents do not make investment recommendations.